**A coworker's AWS code has `global.anthropic.claude-opus-4-8` and mine has `anthropic.claude-opus-4-8`. Which one of us has it wrong?**

Possibly neither, since both are valid IDs for Claude Opus 4.8 and each belongs to a different Bedrock listing:

| Platform | Model ID |
| :--- | :--- |
| Amazon Bedrock | `anthropic.claude-opus-4-8` |
| Amazon Bedrock (bedrock-runtime) | `global.anthropic.claude-opus-4-8` |

Check which of the two each codebase targets. Your coworker's `global.` form is the one for bedrock-runtime, and yours is the one for Amazon Bedrock. A third spelling also turns up around AWS: Claude Platform on AWS, a separate platform from Bedrock, uses the plain `claude-opus-4-8`, the same ID as the Claude API.